**Organization roles and workspace roles on Claude Platform**

Membership in an Anthropic organization carries a role, and the roles on offer depend on the type of organization. A Claude Console organization has five of them, and each one includes access to the Playground.

| Role | What it permits |
| --- | --- |
| `user` | Playground only |
| `claude_code_user` | Playground and Claude Code |
| `developer` | Playground and managing API keys |
| `billing` | Playground and managing billing |
| `admin` | Everything the other four permit, plus managing users |

The three middle roles each add one capability to the Playground. Someone who has to handle both API keys and billing needs `admin`, since neither `developer` nor `billing` lists both permissions.

Workspaces have a vocabulary of their own, with four names: `workspace_user`, `workspace_developer`, `workspace_admin` and `workspace_billing`. The `workspace_` prefix keeps them distinct from organization roles such as `developer` and `admin`.

A Claude Enterprise organization, meaning one on claude.ai, does not use the five Console roles. Its role set is different, and the Admin API, which manages organizations under `/v1/organizations/*`, can assign just two roles there: `user` and `managed`.

Enterprise organizations can call the members and invites endpoints and usage and cost analytics. They also have endpoints specific to Enterprise: groups and group members (both readable and writable), custom-role reads, spend limits and the Claude Enterprise Analytics API. Every one of these calls authenticates with a scoped key that the primary owner creates in claude.ai, and current SDK releases place them under `client.beta.organization`.